**A multi-minute build behind a Claude tool, in TypeScript**

A build that lasts several minutes should not hold back the other tool results of the turn. Async tools on the Claude Messages API solve this: the application replies at once and delivers the outcome later. In TypeScript, the immediate reply is an `Anthropic.ToolResultBlockParam` carrying `status: "running"`. The wait tool must also be declared in an `Anthropic.ToolUnion[]` as `{ type: "wait_20261101", name: "wait", max_wait_seconds: 600 }`. For 10 retries, construct the client with `new Anthropic({ maxRetries: 10 })`.

```typescript
const first: Anthropic.ToolResultBlockParam = {
  type: "tool_result",
  tool_use_id: callId,
  content: "Started the build. It is still running.",
  status: "running",
};
```